**Q: I've got around 25 matters, and a text rollup is a lot to take in. Can the litigation-legal plugin offer something more like a dashboard?**

Yes. The `/portfolio-status` skill in Anthropic's claude-for-legal repository tells Claude to offer a dashboard when the portfolio has more than about 10 matters, so 25 would trigger it. The offer also applies any time the user asks, whatever the portfolio size. It follows the plugin's `CLAUDE.md` entry `## Outputs → Dashboard offer for data-heavy outputs`, shaped for this output. That means counts by risk tier, a timeline of upcoming deadlines, and a sortable matter ledger showing each matter's status, conflicts check and last-touched date.